On Monday morning, Gloria, who owns her logistics company's Claude organization, finds a half-finished routing workflow from an intern available to the entire staff. Nobody had checked it.

The cause is the **Publishing** setting, which lets users add skills and plugins to the organization library on Claude Team and Enterprise plans. Skills are packaged workflows that Claude can use, and a plugin can bundle several of them. When Publishing is set to "Open," anything a user publishes goes straight to the organization library without review and is available to everyone in the organization. Gloria should choose "Requires review" instead, so that an owner checks each skill and plugin first. Submissions then appear on the "Requests" tab of **Organization settings > Plugins & skills**, where she can click "Approve" or "Request changes."